A data scientist wants Claude Code to wait twenty minutes for a reply to begin, so she sets `CLAUDE_STREAM_FIRST_BYTE_TIMEOUT_MS` accordingly. It still gives up just before ten minutes.

The cap comes from `API_TIMEOUT_MS`, the request timeout, 10 minutes by default. Neither the first attempt nor the retry waits for response headers longer than one second less than a positive `API_TIMEOUT_MS`, so she must raise that variable too. At the other extreme, a positive `API_TIMEOUT_MS` under 11 seconds turns this first-byte deadline off.

The deadline covers only the time before response headers arrive. If a reply starts and then goes silent, it no longer applies: the byte-level watchdog, which monitors incoming data, starts only once the headers arrive, and the response follows Claude Code's stalled-stream rules instead.